**How to check Zoom Virtual Agent inside an Android or iOS WebView**

These steps follow the Virtual Agent runbook in the Zoom plugin, a Claude plugin kept in the partner-built folder of Anthropic's anthropics/knowledge-work-plugins repository on GitHub. A WebView is the web surface embedded in a mobile app, and the native bridge is the link between the SDK on the page and the app's Android or iOS code.

1. **Prepare the web surface.** Turn on JavaScript in the WebView. Verify that the CSP (Content Security Policy) permits four things: the Zoom SDK script, websocket, media and wasm execution. Then confirm that `zcc-sdk.js` is not being stripped by a blocker or a proxy.
2. **Load the SDK script.** It comes first in the runbook's lifecycle order.
3. **Wait for readiness.** Either `zoomCampaignSdk:ready` or `waitForReady()` serves this purpose.
4. **Register event handlers.** In the lifecycle order, this follows the wait.
5. **Set up the native bridge.** Inject `window.zoomCampaignSdk.native` on readiness, and wire three callbacks: `exitHandler`, `commonHandler` and `support_handoff`.
6. **Hold back the display calls.** Call `open()` / `show()` only after readiness.
7. **Check the URL policy.** Verify that the app has implemented its handling for `target="_blank"` links and for `window.open`.

Readiness governs two separate items here. It is the moment at which the runbook has the app inject `window.zoomCampaignSdk.native`, and it is the condition that must be met before `open()` or `show()` is called.